**Decision guide: when automatic caching needs help**

On the Claude Messages API, prompt caching stores a request's text up to a `cache_control` marker. Automatic caching means passing `cache_control` at the top level of `messages.create()` so that the API places the marker at the end of each request. Four situations call for something more.

**Your system prompt never changes.** You can give the system prompt its own marker. Automatic caching then handles the conversation after it.

**You call Claude through Amazon Bedrock.** Bedrock (`bedrock-runtime`) answers the top-level `cache_control` field with a 400 error on models that lack automatic caching there. For those models, mark the newest message yourself on every turn. With InvokeModel, add `cache_control` to the end of the newest message. With Converse, add a `cachePoint` after the end of the newest message.

**Your users often pause for more than five minutes.** The five-minute cache may have expired by the time they write. Adding `"ttl": "1h"` to `cache_control` gives a one-hour cache. A write to the one-hour cache costs twice as much as normal input, so choose it only when at least two later requests will read the cached text. With fewer reads it saves no money.

**A single request adds 20 or more content blocks.** The previous turn's cached text then falls outside the last 20 blocks that the API examines. Add a second `cache_control` to Claude's previous reply so that the API also checks from there. When that reply has 20 or more blocks by itself, as a reply with many citations can, mark the user's previous message instead. On the one-hour cache, give this extra marker `"ttl": "1h"` too, since a one-hour marker has to come before any five-minute one.